**Screen share sending in the Zoom Meeting SDK for Web**

Screen share sending with the Zoom Meeting SDK for Web works in desktop browsers only, according to the recommendations in the browser-support reference of the Zoom plugin for Claude (`anthropics/knowledge-work-plugins`). On Safari, the requirements depend on which of the SDK's two views the app uses. Client View needs macOS Sonoma and Safari 17+. Component View works on Safari with earlier versions.